**Variables that a status line script can't read**

A script that relies on `PYTHONPATH` or `LD_LIBRARY_PATH` will find them missing when Claude Desktop on third-party (3P) runs it to produce the organization text above the message box, because variables that alter which code a program loads are removed. Names matching `ANTHROPIC_*`, `CLAUDE_*`, `ELECTRON_*`, or `GIT_*` are stripped too. What remains of the app's own variables makes up the environment of the status line program.